**Q: Experienced with web SDKs, new to Zoom Cobrowse. Which session events should the customer page listen for, and where do I get the PIN for the agent?**

You subscribe with `session.on(...)`. The customer example in the zoom-cobrowse-sdk skill (partner-built Zoom plugin, `anthropics/knowledge-work-plugins`) listens for `pincode_updated`, `session_started`, `agent_joined`, `agent_left` and `session_ended`. The PIN comes from `pincode_updated`: its `payload.pincode` is the value the customer shares and the agent should use to join. The skill treats it as the only user-facing PIN in the Zoom Cobrowse SDK's customer/agent demos.

```javascript
session.on("pincode_updated", (payload) => {
  alert(`Share this PIN with agent: ${payload.pincode}`);
});
session.on("session_started", () => console.log("Session started"));
session.on("agent_joined", () => console.log("Agent joined"));
session.on("agent_left", () => console.log("Agent left"));
session.on("session_ended", () => console.log("Session ended"));
```